An enterprise that wants to drive AI transformation at scale starts by building a foundation, then runs pilots, and ends by spreading the successful pilots across the business. Anthropic labels these three stages, in order, lay the foundation, launch a pilot, and scale impact. Together they make up the three-step approach that Anthropic sets out in its Enterprise AI Transformation Guide.